PR Steward, the Claude Code feature that works on GitHub pull requests, often explains its own behavior. When it doesn't do what you expect on a pull request, the first step is to look for a comment from PR Steward and match that comment to its explanation and next step. Not every problem produces a comment, though. Some of the causes that keep PR Steward from starting leave nothing on the pull request, and in that case you check the possible causes one by one.